The remaining figure of a task budget, the Claude API's beta token allowance for an agentic loop (header `task-budgets-2026-03-13`), is never returned to the client. The countdown is visible to the model alone. Responses carry no remaining-budget field, the `usage` object contains no `task_budget` information, and the SDK provides no accessor for it. A client that wants to follow spending sums token usage across the requests in its loop, or passes its own figure forward through the optional `remaining` field when carrying a budget across compaction.